**A tool call denied twice in Claude Code auto mode**

Suppose auto mode denies a tool call because a hook edited its input, Claude is told to repeat the call as recorded, and the repeat is refused as well. That pattern means the hook rewrites the input on every attempt. Either approve the call by hand after leaving auto mode, or switch off the responsible hook or the mod that contains it. The denial that starts this sequence, and that carries the instruction to try one more time, reads `a hook changed this call's input after the model wrote it`.